Before containers go onto his company's VM, a senior engineer at a ferry operator reviews how they run: as which user, with what privileges, and from which exact image. A teammate has just handed him a Compose file that connects Claude to internal timetable servers.

The file is the reference `docker-compose.yaml` for MCP Tunnels (private beta). All three of its services, `setup`, `cloudflared` and `mcp-gateway`, pin their images by SHA256 digest and share these settings:

```yaml
user: "65532:65532"
read_only: true
security_opt:
  - no-new-privileges:true
cap_drop:
  - ALL
```

The containers therefore run as non-root UID 65532, on a read-only filesystem, with no privilege escalation and all Linux capabilities dropped. The two long-running services, `cloudflared` and `mcp-gateway`, also set `restart: unless-stopped`, which the one-time `setup` service does not. Because it is a reference deployment, his organization is responsible for adapting it to its own security requirements.